Some environments, such as Cowork or a headless machine, have no display or cannot call `webbrowser.open()`. Reviewing a skill's test results there works through a standalone HTML file rather than a server. The user's comments arrive as a downloaded `feedback.json` once they click "Submit All Reviews", and the next iteration picks them up after the file is copied into the workspace directory. The HTML file comes from running `generate_review.py` with `--static <output_path>`, as the skill-creator skill in Anthropic's claude-plugins-official repository instructs.